`max_tokens` on Claude Sonnet 5.5 has to cover both the thinking and the reply. Thinking counts toward the limit even when the thinking content isn't returned, so leave room for the two together. For agentic coding, set the parameter to 128,000, the model's maximum, and stream the response. The Java and PHP SDKs call it `maxTokens`, and the C# and Go SDKs call it `MaxTokens`.

```python
max_tokens=128000
```